Wanting to be thorough, Marguerite wrote her accessibility-audit plugin's release number in two files. For the latest release she raised it to `2.0.0` in the Claude Code marketplace catalog but forgot the plugin's own manifest, which still says `1.4.0`. No error appeared in anyone's session, and nobody on her front-end team received the update.

When `version` is set in both `plugin.json` and the marketplace entry, Claude Code uses the `plugin.json` value without warning. Her plugin's version therefore stayed at `1.4.0`, and users kept their cached copy.

Running `claude plugin validate` exposes the problem. It reports the mismatch in this form:

```
Entry declares version "<a>" but <path>/plugin.json says "<b>"
```

The fix is to set `version` in only one of the two places. Marguerite removes it from the `marketplace.json` entry and changes `plugin.json` to `2.0.0`.